Garbage brand entries whose slug is an entire URL have been seen in QuickDesign's Spy Brands library after someone passed a full Meta Ad Library link to `quickdesign spy add`. When a user supplies such a link, the QuickDesign skill has Claude read the value of `view_all_page_id=...` manually and run `quickdesign spy add <numeric-id>` with just that number. The underlying cause is the BFF backend's `extractPageId()` parser, which doesn't handle `view_all_page_id` in query strings cleanly.